Rafael, a podcast producer, added his bot to a busy Discord server and noticed that strangers who message it get an automatic reply containing a code.

That comes from the default access policy of the Discord plugin for Claude Code, which is `pairing`. Under it, the bot answers a DM with a pairing code. Pairing exists for capturing IDs, so once Rafael has paired his own account he should switch the policy to `allowlist`, which stops strangers from getting pairing-code replies. He can ask Claude to make the change, or run the command directly in his Claude Code session:

```
/discord:access policy allowlist
```

The plugin's quick setup makes this lock-down its final step, right after pairing.